**Reading a trace: four turns of a hand-written Claude Opus 5.6 loop in Python**

A scheduler service interleaves unrelated jobs between API calls. That control flow doesn't fit the per-turn hooks of the SDK tool runner, and the team also prefers not to depend on a beta helper, so it owns the agentic loop. Needing control the runner doesn't expose would lead to the same choice: a custom transport, a request shape the SDK can't build, or per-token streaming where that SDK's runner lacks it.

```python
for _ in range(20):  # cap the turns, including pause_turn resumes
    response = client.messages.create(
        model="claude-opus-5-6", max_tokens=16000, messages=messages, tools=tools
    )
    if response.stop_reason not in ("tool_use", "pause_turn"):
        break
    messages.append({"role": "assistant", "content": response.content})
    if response.stop_reason == "tool_use":
        # run_tools is your own function; it returns tool_result blocks
        messages.append({"role": "user", "content": run_tools(response.content)})
    do_other_jobs()  # your own unrelated work
```

One logged run looked like this:

1. `tool_use`, with two calls. The whole `response.content` is appended, which keeps both `tool_use` blocks in the history. `run_tools` returns two results, each carrying the `tool_use_id` of the call it answers.
2. `pause_turn`. A server-side tool loop hit its iteration limit. The content is appended unchanged, no local tool runs, and the request goes out again.
3. `tool_use`, with one call. One function runs and one matching result goes back.
4. `end_turn`. The loop exits.

Local code executed tools on turns 1 and 3 only, because `tool_use` is the single stop reason that calls for it. A service that sets `pause_after_compaction` must treat `compaction` as a third reason to continue, again appending the content without running tools.